**Question:** No public OIDC endpoint here, and I'd prefer not to stand one up. Is SPIFFE federation with the Claude API off the table?

**Answer:** It's still possible. In Workload Identity Federation (WIF), a SPIFFE federation issuer can supply its signing keys to Anthropic in either of two modes:

- `discovery`: Anthropic reads an OIDC discovery document at a public HTTPS URL. That URL is subject to Anthropic's constraints on URL fields.
- `inline`: you export the JSON Web Key Set (JWKS) for your trust domain and register it with Anthropic directly.

Only `discovery` mode depends on a publicly reachable discovery endpoint, so `inline` is the fit for your case. In both modes, the `iss` claim on your JWT-SVIDs (SPIFFE's signed JWT identities) must be the value you register as the issuer's `issuer_url`.